Months ago, Tomás registered his studio's asset-build server in `claude_desktop_config.json`. In the desktop app, Claude Code never hands the long builds off to run on their own, although the server's authors say it supports that.

What he wants is an MCP task: a long job that a Model Context Protocol (MCP) server runs itself while Claude continues with other work. The obstacle is where the server is configured. A server that comes from `claude_desktop_config.json` doesn't get MCP tasks.

Tomás should first add the server to the Claude Code CLI, then run the build from a terminal session. Terminal CLI sessions have MCP tasks on v2.1.304 or later. If feature-flag fetching is off, he needs an interactive terminal session on v2.1.317 or later. The server must also be connected on protocol revision 2026-07-28, and it still chooses on each call whether to start a task.